**Second chance after `not_applied`?**

*Retry on a fallback model went through, credit status `not_applied`. Fix the request and send the token again, or is it gone?*

Try again, and be quick about it. With Claude's fallback credit beta, the token from a refusal has a 5-minute redemption window. Inside that window, a retry whose `usage.fallback_credit.status` was `not_applied` can often be corrected and still redeem, though that isn't guaranteed. The `reason` value tells you which check to fix.

After more than 5 minutes, the API returns this error:

```text
fallback_credit_token: has expired; retry without it
```

No correction helps at that point. Remove the token and send the retry without one.